**Q: Our team has two ideas for a Zoom app on Windows. One puts every participant in their own window, and the other runs a machine learning model on the video. Which custom UI style suits those?**

Both ideas lead to the Self-Rendered approach, meaning `IZoomSDKRenderer` with raw data, where your app receives the video frames and draws them itself. The Zoom plugin's Meeting SDK (Windows) skill recommends it for apps that need participants in separate windows and for apps doing computer vision or machine learning on the video.

The SDK-Rendered alternative, `ICustomizedVideoContainer`, falls short on both counts. Its video elements are regions within one container and can't be popped into separate windows, and it offers no raw frames to analyze. With Self-Rendered, `createRenderer()` creates a renderer for one participant, and `IZoomSDKRenderer::subscribe(userId)` binds it to that person.